**Q: New here. Our company has a Priority Tier commitment on Claude Opus 4.8. Do I have to opt in on each Messages API call, and how do I stop my test scripts from eating that capacity?**

Opting in isn't necessary. With a commitment, Messages API requests use Priority Tier by default: `service_tier` defaults to `"auto"`, which takes Priority Tier capacity when it's available. To keep a request off your committed capacity, set `service_tier` to `"standard_only"`, as in this Python SDK example:

```python
import anthropic

client = anthropic.Anthropic()

message = client.messages.create(
    model="claude-opus-4-8",
    max_tokens=1024,
    messages=[{"role": "user", "content": "Hello, Claude!"}],
    service_tier="standard_only",
)
print(message.usage.service_tier)
```

That call uses standard capacity alone. The last line prints the tier that the Claude API assigned to the request.